An agency developer whose client runs a Vue.js site for music lessons wants to try Zoom's ready-made video interface before quoting a price. She would like to see it running, read the reference material and start from working code in her framework.

The Zoom plugin's pre-built video UI guide lists where to find each of these for the Zoom Video SDK UI Toolkit. The live demo is at https://sdk.zoom.com/videosdk-uitoolkit, and the official docs are at https://developers.zoom.us/docs/video-sdk/web/ui-toolkit/. The npm package is `@zoom/videosdk-zoom-ui-toolkit`. Zoom publishes sample apps on GitHub for four setups:

- React: https://github.com/zoom/videosdk-zoom-ui-toolkit-react-sample
- Vue.js: https://github.com/zoom/videosdk-zoom-ui-toolkit-vuejs-sample
- Angular: https://github.com/zoom/videosdk-zoom-ui-toolkit-angular-sample
- JavaScript: https://github.com/zoom/videosdk-zoom-ui-toolkit-javascript-sample

She can show the client the demo and start from the Vue.js sample.